About 24 hours after a plan is canceled, plus possibly several business days of bank processing, is how long a refund takes after moving a personal Claude account into a Team or Enterprise organization. That timeline applies to Pro, Max, and Ultra subscriptions bought straight from Anthropic rather than in a mobile app. For those plans the person doesn't cancel anything by hand, because the migration ends the subscription and returns a prorated amount for time not used.